A software team's context tends to be spread over its code, messaging platforms, issue trackers, documentation, and product and production data, and these places can contradict each other. Connecting that scattered context, reconciling the conflicts, and enforcing "the permissions you already set in each tool" is how one Claude marketplace plugin says it hands coding agents organizational understanding. The plugin describing itself this way is Unblocked.